**The model check in Claude API preserved thinking**

The model check is a test that the Claude API applies to `thinking` blocks when a client replays them in a later request. It matters to any harness that sends a single conversation to more than one model. Typical cases are a cheaper model handling easy turns, a fallback used while the primary model is unavailable, and an upgrade from whichever model opened the conversation. It is a second check: it shares the response with the prefix check, which tests whether the conversation before a block has been changed.